Services, queues, databases and API gateways are what one suggested architecture diagram lays out, and that diagram is called a microservices map. Modules, imports and data flow are the contents of another, the codebase architecture explorer. Both appear among the example topics in `code-map.md`, the template for interactive architecture playgrounds in Anthropic's Playground plugin (repository anthropics/claude-plugins-official).